An analyst at a home-health agency builds a chart in Cowork and looks for a way to send her manager a link. She also can't save the conversation out of Claude Desktop or report a bug. Nothing is broken: her Claude Enterprise organization has applied the HIPAA configuration, which brings Claude Code (local mode) and Cowork (local mode) under its Business Associate Agreement with Anthropic.

While the configuration is applied, these features that send session content out of Claude Code or Cowork are not available, and no setting turns them on: publishing and sharing artifacts, including public links; session transcript export from Claude Desktop; uploading files from a Claude Code session to a member's Claude account; feedback, bug reports, ratings, and surveys; and crash and error reports to third-party tools. OpenTelemetry export to the organization's own monitoring tools stays available, although the agreement doesn't cover it.